The Theme examples plugin for Claude Code desktop lists several known limits on when a theme appears. In a new session and after `/clear`, no theme shows until the user sends a message. In a reopened archived session, none shows at first. A session that runs elsewhere, such as over SSH or in WSL, shares no saved theme with the sessions on the local machine.